**The progress log as handoff between sessions**

The progress log is the memory file through which one agent session hands a software project to the next in the multisession development pattern for Claude's memory tool. Before ending, a session writes into it what was completed and what remains. The following session starts by reading the memory files and so has an accurate starting point. Used like this, memory acts as a recovery mechanism: project state comes back without exploring the code base again or retracing decisions already made.